**How do I pick a sensible `max` for the Claude apps gateway's sign-in rate limits instead of guessing?**

Work it out in three steps, since the Claude apps gateway counts sign-ins per client IP address:

1. Divide your developer count by the number of egress addresses they share.
2. Estimate how many developers on a single address will sign in during one `window_seconds` period. That window is 10 minutes by default.
3. Double the estimate. The margin covers retries and people who sign in to both Claude Code and Claude Desktop.

Use the result as the `max` for each limit under `rate_limits`: `device_authorization` for sign-in starts and `device_verify` for code submissions.